**Decision record: one caching policy for a multi-platform Claude gateway**

**Context.** Our gateway forwards chat requests for Claude Opus 5.6 to several platforms, and callers should not have to think about prompt caching, the feature that reuses a stored prompt prefix. The Messages API offers automatic caching, where one top-level `cache_control` field lets the system set the breakpoint on the last cacheable block, and explicit breakpoints, where `cache_control` sits on content blocks.

**Decision.** By default the gateway adds two things: an explicit breakpoint on the system prompt, and the top-level field for the conversation.

```json
{
  "cache_control": { "type": "ephemeral" },
  "system": [
    {
      "type": "text",
      "text": "You are a helpful assistant.",
      "cache_control": { "type": "ephemeral" }
    }
  ]
}
```

**Exceptions.** The gateway omits the top-level field in the three situations where the API would reject it with a 400 error:

1. The route is Amazon Bedrock (`bedrock-runtime`), the single platform without automatic caching. The gateway caches there with explicit breakpoints only.
2. The request already holds 4 explicit block-level breakpoints, counting the one on the system prompt, so no slot is free.
3. The caller's last block has an explicit `cache_control` whose TTL (cache lifetime) differs from the gateway's 5-minute default.

**Consequences.** Two request shapes do not mean two rule sets, because both kinds of breakpoint share the same caching infrastructure. Prompts below the minimum token threshold gain no exemption from the top-level field. The ordering of `tools`, `system` and `messages` matters equally on both paths, the 20-block lookback window limits the search for earlier cache entries on both, and the caching price multipliers are the same. Only the placement of conversation breakpoints needs separate code for `bedrock-runtime`.